**Our fleet mixes Opus, Sonnet, Fable and Mythos versions. Is refusal retry on another model available across all of them?**

Only for specific versions. Server-side fallback, the beta in which the Claude API retries a request refused by a safety classifier on a different model, supports ten model IDs:

- Fable: `claude-fable-5`, `claude-fable-5-1`, `claude-fable-5-2`
- Mythos: `claude-mythos-5-1`, `claude-mythos-5-2`
- Opus: `claude-opus-5`, `claude-opus-5-5`, `claude-opus-5-6`
- Sonnet: `claude-sonnet-5-5`, `claude-sonnet-5-6`

Compare your configured IDs against those ten exactly, since support goes by version and not by family. The beta is offered on the Claude API and on Claude Models on Google Cloud (Anthropic managed), and each request opts in with the `fallbacks` field.